**Q: Need a copy-paste curl for dumping a Managed Agents session's events. Claude API directly, no cloud provider.**

This call to the List Events endpoint of the Claude Managed Agents beta does it:

```bash
curl https://api.anthropic.com/v1/sessions/$SESSION_ID/events \
    -H 'anthropic-version: 2026-10-21' \
    -H 'anthropic-beta: managed-agents-2026-04-01' \
    -H "Authorization: Bearer $ANTHROPIC_API_KEY"
```

Set two shell variables first: `SESSION_ID` holds the ID of the session you want to read, and `ANTHROPIC_API_KEY` holds your key. The three headers carry the API version, the Managed Agents beta name and your credential. With no query parameters, the request applies no type filter and returns events in chronological order. A 200 response contains the events in `data` and a pagination cursor in `next_page`.